**Q: The product we're worried about is manufactured in China and sold in the EU. I figured the claim chart from the ip-legal triage would work there too, since patents are patents. True?**

That belief is mistaken, according to the `infringement-triage` skill in Anthropic's claude-for-legal repository. It states that the US claim-chart framework does not transfer to other patent systems. That framework includes the all-elements rule, the doctrine of equivalents, prosecution history estoppel and §284/§289 damages. When non-US jurisdictions are in scope, the skill has Claude say: "A product manufactured in China and sold in the EU needs CNIPA and EP analysis, not a US claim chart." Claude can still flag the issues a US analysis surfaces, but the infringement and validity calls require jurisdiction-specific review.